Marisol runs IT finance for an agency that uses Claude for Government across several organizations. Before the quarterly review, she wants to know how much prepaid money is left and whether any of it lapsed without being used. She has been asking colleagues to forward her old procurement emails.

As a tenant administrator, she can open the **Billing** page in the tenant admin area instead. For each billing account, the funding pool that holds the tenant's credit, the page shows the **available balance** and any credit that expired unspent since credit was last added. The same page is where tenant administrators set per-organization spend caps, which limit how much any one organization can draw from its account. Marisol can read her numbers and adjust those limits in one place.